**Following one work item through the counters**

The queue statistics of a self-hosted environment in Claude Managed Agents (beta, header `managed-agents-2026-04-01`) are easiest to understand by tracing one work item, the unit a worker claims in order to handle a session. The statistics arrive as a `work_queue_stats` object.

*Waiting.* Until a worker claims it, the item counts toward `depth` (`Depth` in C# and Go). That makes `depth` the figure for backlog alerts and for deciding how many workers to run. Meanwhile `workers_polling` (`workersPolling` in Java and PHP, `WorkersPolling` in C# and Go) counts the workers that polled within the last 30 seconds, which makes it the liveness signal.

*Claimed but unacknowledged.* The item now counts toward `pending` (`Pending` in C# and Go). This stage is brief, because the worker helpers acknowledge an item before processing begins, so the value normally sits near zero. If it stays above zero, a worker has stalled between the two steps, and that sustained value deserves an alert.

*Both stages together.* The timestamp `oldest_queued_at` (`oldestQueuedAt` in Java and PHP, `OldestQueuedAt` in C# and Go) describes the oldest item in either stage and tells you how long it has waited. With no such item, JSON carries `null`, Python and Rust give `None`, Ruby gives `nil`, Java gives `Optional.empty()`, and Go gives `""`.

*Stopped on request.* A default stop request moves the item to `stopping`. On its next lease heartbeat the worker notices, cancels the session's in-flight tool calls and confirms, and the item becomes `stopped`. With `force: true` the item is marked `stopped` immediately, yet tool calls end no earlier, since detection still waits for that heartbeat.